Every question sent to a bicycle shop's parts-finder assistant is preceded by the same 200K-token compatibility catalog. On Claude Opus 4.6, at $5 per million input tokens (MTok), that repeated text costs $1.00 per question.

Prompt caching fits this pattern, because it bills writing content to the cache and reading it back at separate rates. On Claude Opus 4.6 the prices are:

| Operation | Rate | 200K-token catalog |
| :-- | :-- | :-- |
| 5-minute cache write | $6.25 / MTok | $1.25 |
| 1-hour cache write | $10 / MTok | $2.00 |
| Cache read | $0.50 / MTok | $0.10 |

A write costs more than plain input, and each read costs 10% of the base input price, so the savings come from questions that read the cached catalog. The 10% figure belongs to Claude Opus 4.6. Several other Claude models price cache reads at a different percentage.